When an administrator has to find Claude for M365 usage and spend in a cloud provider's billing console and a gateway's logging, the reason is the deployment mode. The Claude Enterprise Analytics API and the admin console's CSV exports serve only users who sign in directly with Claude accounts. The billing console and gateway logs take their place when Claude for Excel, PowerPoint, Word, and Outlook connect through a third-party platform, such as Amazon Bedrock, Google Cloud Vertex AI, Microsoft Foundry, or an LLM gateway.